**Is there an admin setting I'm missing? I want a Claude Tag Bundle credential to cover one of Anthropic's own hosts, and it keeps getting rejected.**

The rejection applies to every credential. Some hosts, Anthropic's own among them, can't be reached by any Bundle credential in the Claude Tag API (beta, Claude Enterprise organizations only). Naming such a host in `allowed_hosts` or in `auth.token_endpoint` returns status `400` with the code `credential_host_not_allowed`. The message starts with the field that holds the host:

```text
{allowed_hosts or auth.token_endpoint}: includes a host that no credential may reach
```

Remove that host from the request. Don't confuse this code with `credential_host_restricted`, which comes from a domain entry that blocks a host.